If Claude Code plugins aren't updating automatically in local sessions of the desktop app, check which marketplaces and plugins auto-update, and also look for errors in your settings, because a settings error halts auto-update in those sessions. To locate such errors, open a terminal in the session's folder and run `claude doctor`. Any change to auto-update or settings should be followed by quitting and reopening the desktop app.